**Claude Code won't touch an old source file of mine that has Japanese comments in it. Every other file in the project edits fine. What's different?**

Check the file's encoding. Claude Code's Edit, Write, and NotebookEdit tools refuse to change a file that isn't valid UTF-8 and also lacks a little-endian UTF-16 byte-order mark. Non-ASCII text saved in a legacy encoding such as Shift-JIS or Windows-1252 falls in that group, so Japanese comments stored as Shift-JIS would trigger the refusal. The same three tools also refuse binary files and UTF-8 files that contain an invalid byte sequence.